# Reading the environment object

When the Claude API's beta Create Environment endpoint (`POST /v1/environments`) succeeds, it answers HTTP 200 with an environment object, the single resource type used for both cloud and self-hosted environments. The sample below answers a request that set a name, a description, `limited` networking with `allow_package_managers` and one allowed host, and two pip packages.

```json
{
  "id": "env_011CZkZ9X2dpNyB7HsEFoRfW",
  "archived_at": null,
  "config": {
    "networking": {
      "allow_mcp_servers": false,
      "allow_package_managers": true,
      "allowed_hosts": [
        "api.example.com"
      ],
      "type": "limited"
    },
    "packages": {
      "apt": [],
      "cargo": [],
      "gem": [],
      "go": [],
      "npm": [],
      "pip": [
        "pandas",
        "numpy"
      ],
      "type": "packages"
    },
    "type": "cloud"
  },
  "created_at": "2026-03-15T10:00:00Z",
  "description": "Python environment with data-analysis packages.",
  "metadata": {},
  "name": "python-data-analysis",
  "type": "environment",
  "updated_at": "2026-03-15T10:00:00Z",
  "scope": "organization"
}
```

The top level identifies the resource through `type`, which is always `environment`, and an `id` with the prefix `env_`. Beside them are `name`, `description`, `metadata`, `config` and three timestamp fields. Of these top-level fields, `scope` is the optional one.

The timestamps show a new resource: `created_at` equals `updated_at`, and `archived_at` is `null`.

Several values appear although the request left them out. `metadata` is an empty object. `scope`, which controls who can see the environment, is `"organization"`, meaning visible to all accounts; an unspecified scope defaults according to organization type. `allow_mcp_servers` is `false`, its default under `limited` networking. That flag permits outbound access to the MCP server endpoints configured on the agent, beyond what `allowed_hosts` lists.

The `packages` block is likewise complete. It has `"type": "packages"` and a key for each of six package managers, and the five that the request did not use (`apt`, `cargo`, `gem`, `go` and `npm`) hold empty arrays.